**Opened the stream late, no preview**

*Managed Agents: I sent a message, opened the stream a moment later with previews on, and saw no incremental text for that reply. Why?*

Most likely the model request had already begun when you connected. In Claude Managed Agents (beta), a connection opened after a model request started gets no event deltas (the live text previews) for that in-flight event. Open the stream first, then send the message, as in this Python SDK example:

```python
with client.beta.sessions.events.stream(
    session.id, event_deltas=["agent.message"]
) as stream:
    client.beta.sessions.events.send(
        session.id,
        events=[
            {
                "type": "user.message",
                "content": [
                    {"type": "text", "text": "Describe the repo in one sentence."}
                ],
            },
        ],
    )
    for event in stream:
        if event.type == "event_delta":
            print(event.delta.content.text, end="")
        elif event.type == "session.status_idle":
            break
```